MCP servers connected to Claude Code see the session's additional working directories in `roots/list`, and they receive `notifications/roots/list_changed` whenever the set of directories changes. Users get a heads-up before their login expires so that background sessions are not cut off, a grey ⏸ footer badge marking manual permission mode, and an "Enable Remote Control for all sessions" toggle in VS Code Settings. All of these were added in Claude Code 2.1.203.